**Q: A chronology is just dates and one-line summaries, so it isn't privileged even if the underlying emails are. Can I forward the one from the litigation-legal plugin to the business team?**

The plugin's own notice warns against that assumption. The working chronology template in the chronology skill of Anthropic's claude-for-legal litigation-legal plugin carries a privilege-inheritance notice. It says a chronology derived from attorney-client-privileged, work-product-protected or common-interest / joint-defense documents inherits their protection status. Distributing it beyond the privilege circle, whether to business stakeholders outside the engagement, opposing counsel or a regulator, can waive protection over both the chronology and the underlying documents. The notice advises storing it with privileged matter material, marking it consistently with house privilege conventions, and making distribution decisions deliberately.